**When a refusal goes unreported**

A refusal can leave no report in the events of a Claude Managed Agents session with async tools (beta header `managed-agents-2026-04-01`). Idle events are the sole place where refusals show up. A working script therefore delays the report, and a message read by the agent before the thread idles means that none is sent. A refusal with neither category nor explanation is also omitted when the thread, with no open script, idles with `end_turn`. The field to check is `stop_details`, written `StopDetails` for C# and Go and `stopDetails` for Java and PHP.